**Decision Guide: Linked Billing in Runlayer**

Runlayer is listed among the agents and products on the Claude Marketplace as an AI security and enablement platform. It is powered by Claude and is meant for enterprises that want to discover, secure and manage their AI clients. It supports an arrangement called linked billing, which is in beta. These questions show whether the arrangement applies to you and what it covers.

**Does Anthropic bill your Claude Platform organization directly?**
This is the condition for linked billing. If Anthropic bills the organization directly, you can link it in Runlayer.

**Who charges for Claude usage after linking?**
Anthropic does. Once the organization is linked, Anthropic bills you for the Claude usage that takes place in Runlayer.

**Do you have an existing Anthropic commitment?**
If so, you can use it for that Claude usage. The other option is to pay as you go.

**Are you planning to pay with credits?**
Some credits can't be used under linked billing, so a credit balance should not be assumed to cover the usage.

**Does linking cover Runlayer's own charges?**
It does not. Any subscription that Runlayer charges is billed separately from the Claude usage that Anthropic bills.

| Charge | How it is billed under linked billing (beta) |
|---|---|
| Claude usage in Runlayer | By Anthropic, through an existing commitment or pay as you go; some credits can't be used |
| Any Runlayer subscription | Separately |